**Q: We run a Claude apps gateway and our `cli` policy covers terminal users. Can those settings also reach people working in Claude Desktop's Code tab?**

Yes, through the `code` key. Claude Code 2.1.296 (October 9, 2026) added `code` to the Claude apps gateway's `managed.policies[]`. It accepts the same settings as `cli`, and those settings are also applied in the Code tab of Claude Desktop.

Know one side effect before rolling it out: when a policy sets `code` beside the `desktop` key, it turns on Claude Desktop's gateway mode. The same release also made failures easier to read. If a Code tab session behind the gateway can't start, including on a machine not set up for the gateway's `code` settings, the reason appears as a reply.